Where people and AI agents both write notes in one shared inbox, it helps to know whether a passage came from oneself, a teammate or an agent. Showing that authorship, grouping notes by team, and setting who may view, comment on or edit them are all listed together under "Workspaces and permissions" in the Claude marketplace entry for the Jetpost plugin.